To avoid Metro resolution failures in a React Native project copied from the Zoom Video SDK sources, install the wrapper package at a fixed version. The partner-built Zoom plugin's setup guide, in Anthropic's knowledge-work-plugins repository, offers `@zoom/react-native-videosdk@2.4.5` as an example. The pinned version replaces the local relative entry `"@zoom/react-native-videosdk": "../"`, which should stay only when the parent package really sits at that exact location.